Tool use requests in the Claude API are priced like regular requests, on total input and output tokens. They do carry more tokens, which come from four places: the tools parameter, tool use content blocks, tool result content blocks and a special system prompt. These added tokens are counted in the same way as the tokens of any regular request. The evaluation answers in the Claude Cookbook guide "Retrieval augmented generation" (July 2, 2024) give this account of tool use pricing.